Nearly every single-model adjustment on Claude Platform should be tried before a second model enters the design. Cache repeated context, trim input, use tool search, send data files through code execution, move work that can wait to the Batch API, audit prompts, test a model upgrade, change effort, and then adjust output length. After those steps come the two multimodel strategies: the advisor, followed by the orchestrator. One lever remains beyond them in the order, and that is fast mode.